A developer who wants a reference template showing how a Claude Code plugin skill is structured and formatted can find one in Anthropic's anthropics/claude-plugins-official repository on GitHub. The template sits in the example-plugin, a plugin that demonstrates Claude Code extension options, at the path `plugins/example-plugin/skills/example-skill/SKILL.md`. It is itself written as a skill, it carries version 1.0.0, and its name is `example-skill`.